**Testing Claude Haiku 4.5 on Bedrock from a terminal**

A quick terminal test of Claude Haiku 4.5 on Amazon Bedrock takes two steps. First, copy your AWS CLI credentials into environment variables with `aws configure export-credentials --format env`. Then send the JSON body to the model's `invoke` path on `bedrock-runtime`. This model's ID ends in `v1:0`, and a path with a colon is signed correctly by cURL 8.9.0 or later, so check your version. The signing itself is done by cURL's `--aws-sigv4` option.

```bash
eval "$(aws configure export-credentials --format env)"

curl https://bedrock-runtime.us-west-2.amazonaws.com/model/global.anthropic.claude-haiku-4-5-20251001-v1:0/invoke \
  --aws-sigv4 "aws:amz:us-west-2:bedrock" \
  -u "$AWS_ACCESS_KEY_ID:$AWS_SECRET_ACCESS_KEY" \
  -H "x-amz-security-token: $AWS_SESSION_TOKEN" \
  -H "content-type: application/json" \
  -d '{
    "anthropic_version": "bedrock-2023-05-31",
    "max_tokens": 256,
    "messages": [{"role": "user", "content": "Name three rivers."}]
  }'
```